**Q: Betas are usually excluded from zero data retention, I thought. Is that the case for Claude's progress updates used to nudge a silent agent?**

**A:** Not for this one. The quiet-agent progress-update pattern is in beta, under the header `thinking-display-updates-2026-08-18`, and it is also eligible for zero data retention (ZDR). One caveat comes with that status: restrictions apply to Covered Models, so check whether the model you call is a Covered Model. The pattern itself requests `thinking={"type": "adaptive", "display": "updates"}`, so that `thinking` blocks with text are progress updates. It then counts the steps in which Claude shows the user nothing and, after several of them, sends a system message asking for an update.